To detect edits to old Access Transparency events, a developer at a podcast-editing startup stores a checksum of each day's export. The scheme is fragile, and she wants an established method for noticing when history is rewritten.

Claude Platform offers one in beta: the Access Transparency transparency log. A transparency log makes a record tamper-evident by only ever appending entries. Whenever the log grows, its operator signs a checkpoint, a short statement that commits to all entries so far through a Merkle tree hash. Someone who keeps a checkpoint can later demand proof that everything it covered is still in the log, unchanged and in the same order. Deleting or rewriting a covered entry is therefore detected. Certificate Transparency and the Go module checksum database rely on this same technique. She replaces her checksums with saved checkpoints from the Compliance API and verifies each new one against the last.